Insight Timer in Claude supports following a favorite teacher and narrowing results. A user who finds a teacher they love can hear more from that teacher. Results can also be refined by duration, by language, or by voice, and a user can simply ask for "more like this." These options appear in Insight Timer's Claude marketplace listing.